**Reference: Teams, SharePoint, and general read tools in the Microsoft 365 connector for Claude**

The Microsoft 365 connector gives Claude a set of read-only tools for work or school accounts. The table lists the main Microsoft Graph permissions each one uses.

| Tool | Purpose | Permission |
|---|---|---|
| `teams_list_teams` | Teams the user belongs to | Team.ReadBasic.All |
| `teams_list_channels` | Channels in a team | Channel.ReadBasic.All |
| `teams_list_channel_messages` | Messages in a channel | ChannelMessage.Read.All |
| `teams_list_chats` | The user's chats | Chat.Read |
| `chat_message_search` | Search chat and channel messages | Chat.Read, ChannelMessage.Read.All |
| `sharepoint_search` | Search documents and pages | Files.Read.All, Sites.Read.All |
| `sharepoint_folder_search` | Find folders by name | Files.Read.All, Sites.Read.All |
| `search_people` | Find people by name or email address | People.Read |
| `get_me` | The signed-in user's own profile | User.Read |
| `get_granted_scopes` | Graph permissions held for the signed-in user | None |
| `read_resource` | Read an item by URI | Depends on the item |

`read_resource` accepts files, SharePoint pages, emails, calendar events, Teams messages, and meeting transcripts. A Teams chat requires Chat.Read, a Teams channel requires ChannelMessage.Read.All, a file requires Files.Read.All, and a SharePoint page requires Sites.Read.All.

The SharePoint search permissions can't be narrowed to chosen sites. Site-specific permissioning with `*.Selected` permissions isn't supported, because the search underneath is tenant-wide.